Knowing whether malware has ever been on a company's systems, and when and where it was there, is the confidence that Stairwell gives the companies it protects from sophisticated threats. To do this, the small North American cybersecurity company has Claude analyze complex security data and summarize it. Anthropic's customer case study lists Stairwell under the cybersecurity industry, with Claude Platform as its product.